# Workshop handout: a first Claude reply from the `openai` Python package

In this exercise you send one message to Claude Opus 5.6 through Anthropic's OpenAI SDK compatibility layer, which lets an official OpenAI SDK call the Claude API.

**Step 1. Get a key.** Your OpenAI key is not the credential here. Use a Developer API key from the Claude Console and place it in the environment variable `ANTHROPIC_API_KEY`.

**Step 2. Check what kind of key it is.** A personal or service account key scoped to the organization needs a companion: the `anthropic-workspace-id` header, sent on every request. One way to cover them all is to make it a default header on the client. The script below does not include the header, so add it if your key is of that kind.

**Step 3. Run the script.**

```python
import os

from openai import OpenAI

client = OpenAI(
    api_key=os.environ.get("ANTHROPIC_API_KEY"),
    base_url="https://api.anthropic.com/v1/",
)

response = client.chat.completions.create(
    model="claude-opus-5-6",
    messages=[
        {"role": "system", "content": "You are a helpful assistant."},
        {"role": "user", "content": "Who are you?"},
    ],
)

print(response.choices[0].message.content)
```

**Step 4. Find the three edits.** Compared with a script aimed at OpenAI, `base_url` now holds the Claude API endpoint, `api_key` holds the Developer API key, and `model` names a Claude model.

**Step 5. Note the endpoint.** The script uses Chat Completions, `POST /v1/chat/completions`. If your own project is written against OpenAI's Responses API, `POST /v1/responses`, it has to move to Chat Completions first, because the compatibility layer does not support the Responses API.